**Q: Does anyone actually see the docstring on my MCP prompt function, or is it only for people reading my code?**

People using the prompt see it. In the MCP Python SDK, the docstring of a function decorated with `@mcp.prompt()` becomes the prompt's description. Claude Code shows that description next to the prompt in the list of commands that opens when you type `/`.

```python
@mcp.prompt()
def book_team_meeting(day: str) -> str:
    """Book the team meeting. Give the day as a date like 2027-03-01."""
    return f"Find an available room for eight people at 9:00 a.m. on {day}."
```

With this function, someone browsing the `/` list in Claude Code reads "Book the team meeting. Give the day as a date like 2027-03-01." beside the prompt before they pick it.